"Where do we upload the files so Claude can edit them?" asked a junior developer working on a sailing club's race-instructions manager. The documents lived on the club's own server, and she had assumed the editing would happen somewhere else.

With the text editor tool on Claude Platform, the work is divided. A supported model such as `claude-opus-5-6` chooses a command (`view`, `str_replace`, `create` or `insert`) and sends it as a tool use request. The tool is client-side and runs in the developer's environment, so her code executes the command against the club's files. A request from Claude looks like this:

```json
{
  "type": "tool_use",
  "id": "toolu_01A09q90qw90lq917835lq9",
  "name": "str_replace_based_edit_tool",
  "input": {
    "command": "view",
    "path": "race_instructions.txt"
  }
}
```

Her handler reads `command`, performs the matching operation on `path`, and returns the result to Claude in the next Messages API request.